**Defining a struct to deserialize non-streaming Claude responses in a language with no SDK. Shape of the main fields?**

Model three parts of the Claude Messages API response. `content` is an array of blocks, each with a `type`, and a block of type `"text"` has its words in a `text` field. `usage` is an object containing `input_tokens` and `output_tokens`. `stop_reason` sits at the top level of the response, beside `content` and `usage` and inside neither. Written as `jq` paths, those are `.content[]`, `.usage.input_tokens`, `.usage.output_tokens` and `.stop_reason`. Declare `content` as a list instead of a string, and check each block's `type` before reading its `text`.